Marcus, a security-minded code reviewer, notices that an agent's search tools turn text written by the model into a pattern the program executes. He asks how the demo defines those tools and whether it limits them.

In the Cloudflare Worker demo in anthropics/claude-quickstarts, the answer is in `src/tools.ts`. That file holds six `betaZodTool` definitions over the fake in-memory filesystem, written in the same shape that `client.beta.messages.toolRunner` accepts. The tools are `read`, `write`, `edit`, `glob`, `grep` and a `bash` stub. Two of them, `glob` and `grep`, compile a `RegExp` (a regular expression) from text the model wrote. For that reason the demo caps both the length of the pattern and the number of matches. Marcus can find both limits by reading those two tool definitions.